**Q: What is the fraud-detection skill in Anthropic's healthcare repo for?**

The fraud-detection skill, defined in `plugins/healthcare/skills/fraud-detection/SKILL.md` in the GitHub repository anthropics/healthcare, screens a Medicare or Medicaid claims corpus for fraud, waste and abuse (FWA). What it produces is a ranked set of investigation referrals, each fully cited, intended for an SIU or program-integrity team, the investigators who review them.

Its description lists the requests it is built for: running a fraud sweep, screening claims for FWA, finding billing anomalies, or generating investigation referrals over a claims dataset. A request to look through a set of Medicaid claims for billing anomalies, for instance, falls within that list.